**`claude plugin marketplace add`: repeat adds and invalid input**

`claude plugin marketplace add` has two notable results besides a fresh success. Running it again for a marketplace that Claude Code already has on disk exits `0` and prints this line, shown here for the project scope:

```text
Marketplace 'your-marketplace' already on disk — declared in project settings
```

A `<source>` argument in a form Claude Code doesn't recognize exits `1` with this message:

```text
Invalid marketplace source format. Try: owner/repo, https://..., or ./path
```